**Pre-approving only some calls to a connected tool**

Ravi is a data analyst whose Claude Code setup connects to a ticketing service. He wants calls for one queue to go ahead without a prompt, so he adds a condition in parentheses to an allow rule. Claude Code responds:

```
Parentheses in an MCP rule work only in deny and ask rules on one tool
```

The ticketing service supplies MCP tools, meaning tools provided by an MCP server. In Claude Code permission rules for MCP tools, parentheses have two limits: the rule must be a deny or ask rule, and it must apply to one tool. Ravi's allow rule fails the first limit, and a rule covering several tools would fail the second. To use a parenthesized condition, he has to express it as a deny or ask rule on a single MCP tool.